**When a later Claude Code policy file discards an earlier definition**

Not every structured value gets blended when a Claude Code managed policy is split between `managed-settings.json` and files in `managed-settings.d/`. A fallback chain of models defined in a later file fully supersedes the earlier chain; that key is `fallbackModel`. A model lineup in a later file does the same under `modelPicker`. A marketplace or managed MCP server redefined under a name that an earlier file already used takes over that entry entirely, with no key-by-key merge, which is the rule for `extraKnownMarketplaces` and `managedMcpServers`.